**OAuth is security, so my proposal on MCP scopes and client registration goes to the Security Interest Group, correct?**

No, it belongs to the Authorization Interest Group. In the Model Context Protocol (MCP) community, authorization protocol mechanics are out of scope for the Security Interest Group. OAuth flows, scopes, client registration and token handling are owned by the Authorization IG and the Working Groups it has spawned. Some topics do sit at the boundary between the two groups: token confusion, audience mismatch, and SSRF (server-side request forgery) in metadata discovery. If your topic is one of those, or you can't tell who owns it, the Security Interest Group triages security topics raised on Discord or GitHub and hands them to the owning group.